Mei maintains an MCP server for a weather station, and it draws a small rainfall chart. She wants to send the picture itself and mark it as something meant for the person reading, and as fairly important.

`ImageContent` in the Model Context Protocol (MCP) schema, version 2026-07-28, is the block for an image provided to or from an LLM. It must have `type: "image"`, a `data` string with the base64-encoded image, and a `mimeType`. The `annotations` and `_meta` fields are optional. Mei uses `annotations` to name the intended audience and a priority, where 1 means most important and 0 means least important.

```json
{
  "type": "image",
  "data": "<base64>",
  "mimeType": "image/png",
  "annotations": {"audience": ["user"], "priority": 0.9}
}
```

Support for particular image types can differ from one provider to another.